**Cutting thinking tokens on a ticket classifier**

A ticket classifier built on Claude Haiku 5.5 spends more reasoning than its short labels need. Its owner considers adding "don't overthink this" to the prompt. Under adaptive thinking, where Claude picks its own reasoning depth per request, such an instruction works unreliably on this model, and the same holds for Claude Fable 5.2 and Claude Sonnet 5.5. The recommended control is effort, turned down. Reading `usage.output_tokens_details.thinking_tokens` across a sample of real traffic shows what the change did.